**Third-party RAG integration recipes**

Pinecone, MongoDB, LangChain v1 and LlamaIndex each have Claude Cookbook recipes for retrieval-augmented generation (RAG) with Claude. The recipe for the Pinecone vector database is dated February 2024, and the MongoDB, LangChain v1 agent and LlamaIndex recipes are dated March 2024. Among the LlamaIndex recipes, `RouterQueryEngine` routes queries to different indices, and `SubQuestionQueryEngine` decomposes complex queries into sub-questions across multiple documents.